**Finding the permissions of an RBAC role with the TypeScript SDK**

To learn which permissions a given organization role carries under role-based access control (RBAC), query the permissions path nested under that role: GET /v1/organizations/rbac_roles/{rbac_role_id}/permissions. The answer arrives as an `RBACRolePermissionsPageCursor`. The Anthropic TypeScript SDK exposes this request on a `permissions` sub-resource of the roles resource, so the method to call, passing the role ID as its first argument, is `client.organization.rbacRoles.permissions.list`.

```ts
const rolePermissions = await client.organization.rbacRoles.permissions.list(
  rbacRoleID,
  { ...params },
);
```